# Troubleshooting: Claude Cited a Paper That Cannot Be Found

**Symptom.** You asked Claude, Anthropic's AI assistant, about research papers by a particular author. It answered confidently with titles, but one or more of those titles cannot be located.

**Possible diagnosis.** The answer may contain a *hallucination*, an error in which an AI makes something up. Citing a research paper that doesn't exist is one form it takes. Related forms are fake statistics and wrong facts about real people or real events. In an example shown by Anthropic, Claude was asked about papers written by Jared Kaplan and confidently gave titles, none of which existed. Anthropic noted that finding such an example took a while.

**Cause.** AI assistants such as Claude learn from huge amounts of internet text and get good at working out which words or ideas usually follow. That serves most questions well. For something obscure, such as the specific papers of a relatively unknown researcher, there is too little information to draw from, so the AI guesses and sometimes guesses wrong.

**What to do.**

- Ask how confident it is and whether anything might be wrong. An AI frequently knows that its answer is wrong and only wanted to sound confident.

  ```
  How confident are you in these titles? Might anything here be wrong?
  ```

- Since sources were already given, ask it to check that they actually support what it is saying.

  ```
  Check whether these sources really support your statements.
  ```

- Where a claim came with no source, such as a bare statistic, ask it to find sources that back the claim up.

These three requests apply to other AI assistants as well as to Claude.